**We run Claude on Amazon Bedrock, plus a bit on Vertex AI. I've captured some request bodies. Can I feed them to `drop_block_probe.py` to see which thinking blocks get dropped?**

No. That probe is first-party only: it talks to the Claude API's `/v1/messages` endpoint using an Anthropic key or token, and it cannot replay captures taken on Amazon Bedrock or Google Cloud Vertex AI. To examine the preserved-thinking check on those platforms, send the requests through your account's own client and read the `input_transformations` field from its responses, where dropped thinking blocks are reported. The check, which compares a thinking block's signature with the conversation before it, applies only to models with preserved thinking, such as Claude Opus 5.5 or Claude Sonnet 5.5.